A workflow run follows a set order in Claude Managed Agents (beta). First, the agent that the session runs writes a workflow, a program that runs many agents, and starts the run. The server executes it in the background. The program passes results on between agents and between phases, the named stages of the run. At the end, the session's agent gets a turn to read what the run did, after which it can answer you or start another run. In some cases that last turn comes later or doesn't come.